**Isn't the Claude Cookbook's zoom tool just enlarging the same shrunken picture Claude already looked at? How would that help?**

It crops from the full-resolution original image, which may be larger than the copy Claude saw. Each zoom call goes through these steps:

1. Claude requests a region as pixel coordinates (x1, y1)–(x2, y2).
2. The tool maps those coordinates onto the full-resolution original and crops the region from it.
3. The tool scales the crop up to the largest size the model's image budget allows and returns it.

Cropping from the original instead of the downscaled copy lets the zoom use every pixel your original image has. For claude-fable-5, the model in the Python notebook, the budget is 2576 pixels per side and 4784 visual tokens, each token being one 28×28-pixel patch.